**Giving background shell commands more time in Agent SDK and cloud sessions**

A shell command running in the background of an Agent SDK session or a cloud session has a default time limit. If such commands need longer and foreground timeouts should be left alone, Claude Code has a variable for exactly that case. Claude Code 2.1.336 added it on December 3, 2026, under the name `BASH_DEFAULT_BACKGROUND_TIMEOUT_MS`.